**Does risk detection in self-hosted Managed Agents cost anything to run?**

*I'm new to self-hosted Claude Managed Agents and noticed something called risk detection. What does it do, and is it free?*

Risk detection runs checks that review your agents' sessions, and those reviews cost money. Every review is a call to a model, Claude Haiku 5.5, so each one generates model usage that gets billed. The calls go through the inference provider that your server uses, and the charges come from that provider.

Two things determine which sessions get reviewed. The first check covers sessions from the last 28 days, and the daily check after that covers sessions that are new or have changed since the last check. An administrator can also narrow the review by selecting fewer agents.